**Schema locations that invalidate an MCP tool definition**

A tool parameter that sits inside an array's `items`, a composition branch (`oneOf`, `anyOf`, `allOf`, `not`), a conditional (`if`/`then`/`else`) or behind a `$ref` cannot be mirrored into an HTTP header under Model Context Protocol (MCP) revision 2026-07-28. Only properties reached from the schema root by `properties` keys alone qualify, including nested object properties. The restriction applies to the Streamable HTTP annotation `x-mcp-header`, and misplacing it invalidates both the annotation and the whole tool definition. This `inputSchema` fragment is invalid because the path goes through `items`:

```json
"targets": {
  "type": "array",
  "items": {
    "type": "object",
    "properties": {
      "region": { "type": "string", "x-mcp-header": "Region" }
    }
  }
}
```